**The `web_fetch` prior-appearance rule**

The `web_fetch` tool in Claude Managed Agents was narrowed on October 7, 2026 to URLs that had already appeared in the session, a change that reduces the risk of data exfiltration. Qualifying places include the text of a user message, a `web_search` result, and a page that `web_fetch` returned earlier. A URL does not qualify when it appears only in Claude's own output, the agent's system prompt, an attached document, or the output of a tool such as `bash`, `read` or an MCP tool.